A staffing consultant with no technical background has an idea for better hiring software. She doubts that someone like her could produce something customers would pay for.

Anthropic's case study on Anything offers a close example. Shane, a non-technical founder, used Anything, whose AI agent is powered by Claude and the Claude Agent SDK, to build PipelinePro. PipelinePro is a recruiting ATS (applicant tracking system) and client-intelligence platform.

Four features of PipelinePro are named: Zoho Recruit sync, candidate scoring, AI interview bots, and a client portal. At the time of the case study, Shane was already demoing the product and selling it to customers. For the consultant, the relevant points are that the founder was non-technical and that the result was a full recruiting platform on sale.